**`/diff` with several repositories in Claude Code**

`/diff` gained two multi-repository abilities in Claude Code 2.1.352 (December 17, 2026). First, it received tabs for the repositories in a session, for example a repository brought in with `/add-dir`. Second, it began working in sessions that were started in a folder holding several repositories.

```
/diff
```